# Checklist: restarting a message thread from its params

The SDK helper for message threads (Claude Messages API, beta, header `message-threads-2026-08-12`) exposes *params*: its fields plus the full conversation. Read them with `thread.params` in Python, TypeScript and Ruby, `thread.Params` in C# and Go, `thread.params()` in Java, or `$thread->params()` in PHP. Handing them to the method that creates a helper begins a new thread. Go through these points first.

1. **Confirm that a restart is needed.** It is when a thread with a response needs different `system`, `tools` or a fixed field (a value that the API stores with the thread and requires unchanged). Forking and updating the fork ahead of its first turn also covers that case.
2. **Trimming history requires params.** A fork can't branch from an earlier response; it takes everything. To discard, say, the last three exchanges, shorten `messages` in the params.
3. **Strip thinking blocks when appropriate.** On a model with preserved thinking, a change to `system` or `tools` calls for the params route with the thinking blocks left out. A fork would retain them.
4. **Supply request options again.** The params omit them in every SDK other than Ruby.
5. **Count `cache_control` breakpoints.** Messages from params go out precisely as you originally gave them, breakpoints and all, and the limit is 4. An agent that marked its newest message on each of five turns would carry five. The API answers such a request with a 400 error whose code is `thread_unsupported_request`, so remove the extras before the first turn.